# Case study: taking a personal Claude Code plugin to a team repository

Marco scaffolded a Claude Code plugin called `my-tool` with `claude plugin init` and has used it for a while. His colleagues on the `billing-app` repository now want it as well.

His first assumption is that the plugin belongs to the project he was in when he ran the command. It doesn't. `claude plugin init` writes to `~/.claude/skills/`, his personal skills directory, which every project on his machine shares and which isn't part of the repository.

A plugin that should load for everyone in one repository goes at `<project>/.claude/skills/<name>/`, and the developer creates that layout personally. The manifest, `.claude-plugin/plugin.json`, has to come along. From the project root, Marco copies the plugin and validates it:

```bash
mkdir -p .claude/skills
cp -r ~/.claude/skills/my-tool .claude/skills/my-tool
claude plugin validate .claude/skills/my-tool
```

The validator reads the manifest plus the frontmatter of every skill, agent and command file. It prints `Validation passed` and exits `0`. Had he wanted warnings to fail the run, he would have added `--strict`. Claude Code loads repository-shared plugins only under certain conditions, so Marco asks a colleague to confirm that it loads.

He also has a second scaffolded plugin, `old-tool`, that he no longer wants in his sessions. Deleting its directory would stop it from loading. Since he wants to keep the files, he disables it:

```bash
claude plugin disable old-tool@skills-dir
```

That ID is the one `claude plugin init` printed. `skills-dir` fills the slot where a marketplace name usually goes, because the plugin loads from the skills directory and not from a marketplace.